To hand a customer problem to a manager or to product or engineering, a support agent can write a short structured note. It begins with the line `ESCALATION: [Customer Name] — [One-line summary]`, then gives Urgency (Critical, High or Medium), Customer impact, History (a brief background of 2-3 sentences), What I've tried, What I need (the specific help or decision), and Deadline. This layout is the escalation format of `/draft-response`, a skill in the customer-support plugin of Anthropic's knowledge-work-plugins GitHub repository.